Nobody has reviewed Oskar's firmware change yet, but the status on his pull request shows one of two sign-offs already counted. He assumes the count is wrong.

The full title of his **Claude Approvals** check is **Waiting on human review from any person (1/2)**. In Claude Approvals, the first number is the approvals counted so far and the second is the approvals that the repository's policy asks for. The author usually counts as one already, which likely explains the 1. Oskar's next step is to ask someone with write access to approve.

The wording can vary. The title can omit "from any person", or it can name the people or the team that a rule asks for. If it names people or a team without "any person", the numbers count only their approvals.